A Claude Console IP allowlist controls where an API key works, but it does not control how long the key keeps working. The list, a beta feature, refuses requests to covered services from unlisted addresses and sets no time limit. Because of that gap, Anthropic recommends pairing the allowlist with one of two other measures: a short key expiration or Workload Identity Federation.